**Someone told me the eas-* skills in Claude's Expo plugin all rely on a paid service. True?**

That matches the listing. In the Claude plugin marketplace, the "What's included" part of the Expo plugin's page shows six skills, and each description begins with the label "EAS service (paid)." The six are:

- `eas-app-stores`
- `eas-hosting`
- `eas-observe`
- `eas-simulator`
- `eas-update`
- `eas-update-insights`

Between them they handle app store submission, web and API route hosting, EAS Observe, remote simulators, over-the-air updates, and health checks for published updates. The listing applies the paid label to the EAS service behind each skill and gives no prices.